# A letter to a new teammate: picking the client path in the Claude API Java SDK

Welcome aboard. Before your first ticket, learn how our Java code reaches the Claude API, because every import depends on it.

The Anthropic Java SDK has two entry points for message requests. `client.messages()` serves non-beta features and takes its types from `com.anthropic.models.messages`. `client.beta().messages()` serves beta features and takes its types from `com.anthropic.models.beta.messages`. The status of the feature you want tells you which one to call. Each package has its own `MessageCreateParams`, so check that your import matches the call.

Most of the tools you will touch are non-beta: the memory tool, tool search, web search, strict tool use and programmatic tool calling all go through `client.messages()`. The memory tool is the quickest to add, since its builder needs no settings:

```java
.addTool(MemoryTool20250818.builder().build())
```

Strict tool use is nearly as easy to place. Its types are `Tool` and the nested `Tool.InputSchema`, and it stays on the non-beta path.

The MCP connector is the tool feature that will send you to the beta client. It comes in two pieces, and both belong on one request: `.addMcpServer(...)` adds the server, and a `BetaMcpToolset` built with `mcpServerName(...)` goes in as a tool.

```java
.addMcpServer(...)
.addTool(BetaMcpToolset.builder().mcpServerName(...).build())
```

Notice that `.addTool(...)` appears in both snippets. The method name will not tell you which path you are on. The first snippet belongs to a request sent with `client.messages()`, and the second to a request sent with `client.beta().messages()`.